For a weekend hackathon, a developer is building a parking-spot finder that calls Claude. She would rather not go through a browser login, and her first draft passes a secret string around between functions by hand.

The Claude API accepts an API key as the alternative to signing in with the `ant` command-line tool. She creates a key, then sets it as an environment variable:

```bash
export ANTHROPIC_API_KEY="sk-ant-..."
```

No hand-passing is needed after that, since the Claude SDK and the `ant` CLI each read `ANTHROPIC_API_KEY` automatically.

The `export` applies to the current shell session only, so a new shell will not have the key. Setting it for every new shell, or on Windows, is covered on the CLI authentication options page. While the variable is set, it is used in place of any `ant auth login` credentials.